**Q: I'm new to the Claude API and want to see our members' spend limits from the terminal. What's the simplest command? Do I have to send JSON?**

No JSON is needed. List Effective Spend Limits is a GET request with no body, and none of its query parameters are required:

```bash
curl https://api.anthropic.com/v1/organizations/spend_limits/effective \
    -H 'anthropic-version: 2026-10-21' \
    -H "Authorization: Bearer $ANTHROPIC_API_KEY"
```

The call returns each member's effective spend limit and period-to-date spend. Without parameters, a page covers up to 20 members, with one row per period that each member resolves a limit for. The optional parameters are `limit`, `page`, `period[]` and `user_ids[]`. This works for Claude Enterprise organizations only, not for Claude Console organizations.